The claude-for-msft-365-install build script checks each statement in `access_policies`, the Claude Office add-in's list of allow/deny rules. It warns on a bad `effect`, an unknown resource or identifier type, a missing or duplicate operator, and a `file_path` identifier on an `uploaded_file` resource. It also warns when a statement has a rule on a sensitivity label's name (`mip_label_name`) and no GUID rule (`mip_label_guid`) beside it. This statement draws the `file_path` warning, and it could never match, because uploads have no path:

```json
{
  "effect": "deny",
  "action": "file.upload",
  "resource": {
    "type": "uploaded_file",
    "identifiers": [
      { "type": "file_path", "startsWith": "//fileserver/restricted/" }
    ]
  }
}
```